An auction house routes all API traffic through an internal proxy that drops headers it doesn't recognize. Its cataloging assistant needs to carry notes on consignors from one session to the next, and the developer fears that an opt-in header will be lost on the way.

The memory tool on the Claude API, which lets Claude save and reread files across conversations, requires no beta header. An ordinary Python request declares it:

```python
client = anthropic.Anthropic()

message = client.messages.create(
    model="claude-opus-5-6",
    max_tokens=2048,
    messages=[{"role": "user", "content": "Draft the lot notes for this consignor."}],
    tools=[{"type": "memory_20250818", "name": "memory"}],
)
```

One detail causes confusion. The SDK memory helpers and the tool runner, which handle the tool loop for you, sit in the SDK's beta namespace, as in `client.beta.messages.tool_runner`. That placement concerns the helpers. The tool itself works through `client.messages.create` on all Claude 4 and later models.